**While comparing Bedrock options I noticed two effort lists that look suspiciously alike, one under bedrock-runtime and one under Managed Agents. Am I missing a subtle difference?**

You aren't. The Messages API list for Amazon Bedrock (bedrock-runtime) and the Managed Agents list for Amazon Bedrock name the same 17 models that support effort, the parameter governing how many tokens Claude spends per response. They are Claude Fable 5.2, 5.1 and 5; Claude Mythos 5.2 and 5.1; Claude Opus 5.6, 5.5, 5, 4.8, 4.7, 4.6 and 4.5; Claude Sonnet 5.6, 5.5, 5 and 4.6; and Claude Haiku 5.5.

The Bedrock list that really differs is a third one: the Messages API on Amazon Bedrock, which covers 11 models.